Local and remote session endpoints divide session coverage in Anthropic's Compliance API. The local family returns Cowork, Claude Code, and other sessions that users run on their machines or in Claude add-ins while signed in with a Claude Enterprise account. The remote family returns Cowork sessions in the cloud, Claude Tag sessions started in Slack, and sessions in the new projects experience; coverage of the last two is in beta. Both accept a Compliance Access Key with `read:compliance_user_data`. Claude Code cloud sessions are returned by neither, unless they belong to a project in the new projects experience.